# Polling Compared with Push in Zoom Integrations

A Zoom integration can poll, asking the API for news on a timer, or it can have Zoom push the news to it. The rate-limits reference in the Zoom plugin, a partner-built Claude plugin in Anthropic's knowledge-work-plugins repository, favors push. Two of its five best practices concern this choice: using webhooks instead of polling, and using QSS for quality data. The other three are caching GET responses, batching operations and distributing requests over time.

| Need | Polling approach | Push approach |
|---|---|---|
| Meeting changes | Fetch meetings every minute, using API quota | Receive webhook events such as `meeting.started` |
| Quality of Service data | Poll the Reports API | QSS, which streams telemetry via webhooks/WebSocket |

The meeting case looks like this in code:

```javascript
// DON'T: Poll every minute
setInterval(async () => {
  const meetings = await getMeetings();  // Uses API quota
}, 60000);

// DO: Receive webhook events
app.post('/webhook', (req, res) => {
  const event = req.body;
  if (event.event === 'meeting.started') {
    handleMeetingStarted(event.payload);
  }
  res.status(200).send();
});
```

QSS, the push-based option for quality telemetry, delivers data 4-6 times per minute and reduces the need for Reports API polling.

Push has limits of its own, which the reference also lists. An application may hold a maximum of 10 event subscriptions, although each subscription may cover any number of events. The event subscription API falls under the Heavy rate-limit category. WebSocket allows only 1 subscription connection at a time, and opening a new connection closes the previous one.